`kind-quickstart.sh` runs the Kubernetes tier of the Claude Cookbook recipe "Hosting your agent" end-to-end on a local kind cluster, with no cloud account. It prints bearer tokens for two demo tenants, alice and bob. Callers reach the Python Claude Agent SDK agent with the same `curl -N POST /sessions/{id}/messages` request as on the Docker and Modal tiers, now aimed at the gateway on port 8080 with an `Authorization: Bearer <token>` header.

```bash
cd hosting/kubernetes
ANTHROPIC_API_KEY=sk-ant-... ./kind-quickstart.sh
```